**Maximum session length** in Claude for Government caps how long a member can stay signed in before having to sign in again, and the cap holds even while the member is active. It applies to all products and has no maximum by default. Values range from 60 minutes to 525,600 minutes (365 days). Each configuration level, such as tenant or organization, can set or shorten the maximum, but none can lengthen it past what the level above allows.